`docker compose down` stops a Docker Compose MCP tunnel stack on Claude Platform (research preview), and its form depends on the reason. Suspected breach:

```bash
docker compose down --timeout 0
```

Planned decommissioning:

```bash
docker compose down
```

Helm deployments make no such distinction and run `helm uninstall mcp-tunnel -n mcp-tunnel` both times. Claude Enterprise has separate steps for breach response and removal.